**Choosing a first setting for three features in one product**

A logistics startup uses Claude Sonnet 5.5 in three places: a background job that writes shipment summaries, a coding agent for internal scripts, and a chat window where drivers complain about slow first words. One configuration serves all three poorly.

Each workload gets its own starting `effort`, the Claude API setting that controls how much Claude Sonnet 5.5 thinks:

- **Summaries:** begin at `high`, the Claude API default, which suits work that is neither agentic nor latency-sensitive.
- **Coding agent:** for agentic coding and multistep tool use, begin at `medium` when tasks are well specified, and go to `high` for harder or longer ones.
- **Driver chat:** begin at `medium` or `low`, since higher effort lengthens the wait before the reply starts.

If quality falls short in the chat, the startup should raise the effort level there.